**Q: Claude Code ran my tests and refactored a module, so I figure it has built-in "Run Tests" and "Refactor" tools. What are they called?**

Those tools don't exist. As Claude Academy's course on Claude with Google Cloud's Vertex AI describes it, Claude Code has no specialized tools such as "Refactor", "Run Tests", "Install Dependencies" or "Create Migration". It has basic, generic ones, including `bash` to run commands, `glob` to find files, `grep` to search file contents, and `read`, `write` and `edit` for files. When you ask for a refactor or a test run, Claude Code figures out how to accomplish the task by combining those basics. Installing dependencies, for example, comes down to reading project files and then running commands with `bash`.